**Local stdio MCP server in a Claude Code plugin. No network transport, so no security precautions needed, right?**

Not right. A stdio server is one that Claude Code spawns as a child process and talks to over stdin/stdout, and the server types reference in the plugin-dev toolkit's mcp-integration skill gives it a security list of its own with four recommendations. Validate command paths. Don't execute commands that users provide. Limit the server's access to environment variables. Restrict its access to the file system. A basic stdio configuration from that reference looks like this, with `command` and `args` defining the process that Claude Code starts:

```json
{
  "my-server": {
    "command": "node",
    "args": ["${CLAUDE_PLUGIN_ROOT}/servers/my-server.js"]
  }
}
```